**Exercise: find the four faults in this plan (Claude Managed Agents, Anthropic Java SDK)**

A developer posts the following plan for a Java service that uses Claude Managed Agents through the beta `client.beta()` API.

> 1. For local testing I'll put my API key in a constant.
> 2. Each time a ticket arrives, the handler calls `client.beta().agents().create` and then opens a session.
> 3. To switch everyone to a new system prompt, I'll send it once with `agent_with_overrides`.
> 4. I don't know the Java class for that override form, so I'll derive it from the JSON in my cURL test.

Work out what is wrong with each line before reading on.

**Line 1.** Hardcoding a key is discouraged. The preferred setup for local development is `AnthropicOkHttpClient.fromEnv()`, which draws credentials from the environment. A profile created by `ant auth login` works with it, as do `ANTHROPIC_API_KEY` and `ANTHROPIC_AUTH_TOKEN`.

**Line 2.** Agents are persistent, so there is no need to make one per ticket. Create the agent once, keep its ID, and give that ID to `client.beta().sessions().create` for every ticket. The handler should contain no agent creation.

**Line 3.** `agent_with_overrides` is a form of a session's `agent` field. It can replace the model, system prompt or tools, but only for the one session that uses it. Later sessions would still get the prompt set on the agent object.

**Line 4.** A cURL shape is no safe basis for guessing Java classes, methods, namespaces, fields or behavior, and neither is another language's SDK. The binding should be confirmed in the Java SDK repository or on the relevant docs page.